**Q: I want my Python MCP server to wake up every minute and ask the client's model for something. Is a background loop okay?**

No. SEP-2260 (Model Context Protocol, created 2026-02-16, Final) explicitly prohibits this pattern, called standalone server push. It was never explicitly documented or recommended, and it looks like this:

```python
# ❌ PROHIBITED: Standalone server push
async def background_task():
    while True:
        await asyncio.sleep(60)
        # Try to initiate sampling without any client request context
        await session.create_message(...)  # NOT ALLOWED
```

The problem is that `session.create_message(...)` starts sampling, a request for LLM assistance, with no client request behind it. Sampling has to occur while the server processes something the client asked for, such as `tools/call`, `resources/read` or `prompts/get`. Consult the current MCP specification for changes made after the SEP was finalized.